A pathology fellow reading a colleague's pipeline command is puzzled: the same tool name he saw in an inherited-variant run now shows up in a tumor analysis. He also wants large rearrangements in the tumor reported.

Anthropic's Bio-Research plugin clears this up in its nf-core/sarek reference. Three somatic callers are listed for `--tools`: `mutect2` (GATK Mutect2), `strelka` (Strelka2 somatic) and `manta`, which handles structural variants. The name `strelka` appears twice in the tool lists, once among germline callers as Strelka2 germline and once among somatic callers as Strelka2 somatic, so seeing it in both kinds of run is expected.

For structural variants, the fellow can include `manta` in the comma-separated list:

```bash
--tools mutect2,strelka,manta
```